Drag and drop is one of the ways to upload files to Claude: a file can be pulled directly into the chat window. Clipboard paste is another, and it applies to images, which can be copied and then pasted into Claude. Both methods exist alongside the "+" button in the chat box and its "Add files or photos" menu entry.